If a teammate argues that a tool server must be approved by Anthropic because Anthropic's Claude Platform documentation lists it, the argument fails. Ownership and operation of the listed servers lie outside Anthropic, and a listing is not an endorsement. What the entries have in common is that third parties designed them to work with the Claude API. These entries are the remote MCP server examples, and deciding whether to trust one is left to the user, who should check its terms and security practices first.